A consultant named Ines normally works on her Claude subscription, but a customer has handed her their key for one afternoon of Claude Code work. She wants it to apply in a single terminal window, with nothing saved to her machine's configuration.

Setting the `ANTHROPIC_API_KEY` environment variable for the current terminal session only does this. The syntax depends on the shell.

macOS or Linux:

```bash
export ANTHROPIC_API_KEY='your-api-key-here'
```

Windows CMD:

```cmd
set ANTHROPIC_API_KEY=your-api-key-here
```

Windows PowerShell:

```powershell
$env:ANTHROPIC_API_KEY="your-api-key-here"
```

She replaces the placeholder with the customer's key. As long as the variable is set, Claude Code prefers the key over her subscription login, and usage is billed at API pay-as-you-go rates to the API account associated with it, here the customer's. Running `/status` in Claude Code confirms which authentication method is active.